**Q: New version of my already-published Claude directory plugin. How do I see where it stands?**

You can follow each new plugin version through the security scan, review, and publishing in the developer portal at claude.ai/directory/manage. Open the plugin from **Submissions**. The status appears next to the plugin's name, and the card under it says what happens next.

When a version is already live, the status is **Published**, and the card also reports what is happening with any newer version, such as being scanned, waiting with a reviewer, or not passing. If the newer version doesn't pass, the published one is unaffected. You need to act only when the card names a newer version that needs changes. Review time isn't fixed.